**Grouping fields in Get Artifact Activity rows**

`product`, `user_id` and `rbac_group_id` are optional fields on rows from the Claude API endpoint `GET /v1/organizations/analytics/artifacts`. Each one is present only when the request named that dimension in `group_by[]`. A fourth field, `rbac_group_name`, gives the RBAC (role-based access control) group's display name alongside `rbac_group_id` when name resolution is available. It is null if the group has been deleted or its name could not be resolved, and `rbac_group_id` remains the stable key.